A search term may be absent from a code chunk and still appear in the short explanation Claude wrote to situate that chunk in its document. Keyword search limited to the original text would miss such a chunk, so the Claude Cookbook's contextual retrieval guide of September 13, 2024 indexes both texts in Elasticsearch, as this Python mapping excerpt shows:

```python
"content": {"type": "text", "analyzer": "english"},
"contextualized_content": {"type": "text", "analyzer": "english"},
```

Matching keywords against the original chunk and its explanatory context together is what the guide names Contextual BM25.